# Requirement priority in the write-spec skill

Anthropic's product-management plugin, published in the knowledge-work-plugins repository on GitHub, includes a skill called write-spec that guides Claude in writing a product requirements document (PRD). One of its central jobs is to sort a feature's requirements into three priority tiers.

The top tier, Must-Have or P0, holds the requirements without which the feature cannot ship. Taken together they form the minimum viable version of the feature. The skill supplies a single test for membership: "If we cut this, does the feature still solve the core problem?" When the answer is no, the requirement is P0.

The middle tier, Nice-to-Have or P1, covers requirements that significantly improve the experience even though the core use case works without them. These frequently turn into fast follow-ups after launch. The skill warns that P1 is not a wish list: an item belongs there only if the team is confident it will build it soon.

The last tier, Future Considerations or P2, lists work that is explicitly out of scope for v1 but that the design should support later. Writing these items down keeps the team from making accidental architectural decisions that would make them hard to add. For this reason the skill calls P2 requirements "architectural insurance": nobody builds them now, yet they guide design choices.

The skill asks for the P0 tier to be kept tight and advises being ruthless about it, on the grounds that a tighter must-have list lets a team ship and learn faster. Its summary is "If everything is P0, nothing is P0," and it asks that each must-have face the challenge "Would we really not ship without this?"